An IT lead at a logistics firm on an Enterprise plan gets a ticket from an analyst who wants Claude beside her browser tabs while she works, and who asks where else she can hand off tasks. Claude Cowork runs in four kinds of places: Claude Desktop for macOS, Windows, and Linux (beta); the web at claude.ai; the Claude app for iOS or Android; and the Claude in Chrome side panel. The side panel fits her request, and it opens with a click on the Claude icon in the toolbar. On Enterprise plans it has a prerequisite: an owner has to enable two things, Claude in Chrome and Cowork in the cloud. The IT lead should confirm that an owner has turned on both before telling the analyst to try it.